Some content on Claude Platform is created under a user profile, and some isn't. When Anthropic accesses or preserves content of the first kind, the Access Transparency event in the Compliance API Activity Feed links back to that profile with a tagged ID of the form `uprof_...`. Events about content of the second kind have no such key at all. The link is a string field called `user_profile_id`.